For work with agents, one supply chain integration gives Claude the tools `start_agent_session`, `end_agent_session`, `prompt_agent`, `get_agent_response` and `list_agents`. For work with artifacts, it supplies `save_artifacts`, `read_artifact` and `list_artifacts`. Both groups of tools belong to Optilogic, whose Claude Marketplace listing connects Claude to its supply chain design platform.